# Adapting the Helm commands when your MCP tunnel install isn't named `mcp-tunnel`

Replacing the setup-created certificate authority (CA) of a Claude Enterprise MCP tunnel uses commands written for `values.yaml` and the name `mcp-tunnel`. An install with a different name puts that name wherever `mcp-tunnel` appears, in all steps and commands, including those on linked pages. Here the install is `tools-east`.

Begin with `values.yaml` (on Argo CD, the Application) and fix whatever differs: `tunnel.domain` must be set, `setup.skip` must not be `true`, and `certificates` must contain only `setupTokenSecret`, naming the `tunnel-setup` Secret. Confirm that the tunnel has room for a new CA, and record the old fingerprint.

Store the setup token that an Owner created. The subshell prompts for it and creates nothing if the input is empty.

```bash
kubectl -n tools-east delete secret tunnel-setup --ignore-not-found
(
  printf 'Setup token: '; read -rs TOKEN; echo
  [ -n "$TOKEN" ] && printf %s "$TOKEN" |
    kubectl -n tools-east create secret generic tunnel-setup \
      --from-file=setup-token=/dev/stdin
)
```

Expect `secret/tunnel-setup created`.

Next, null the four CA keys. This is irreversible, and the server certificate can't be renewed until setup passes, so have the upgrade ready to run immediately.

```bash
kubectl -n tools-east patch secret tools-east \
  -p '{"data":{"ca.crt":null,"ca.key":null,"ca-pending.crt":null,"ca-pending.key":null}}'
```

Run setup at your recorded chart version and digest, changing nothing else.

```bash
helm upgrade tools-east \
  oci://us-docker.pkg.dev/anthropic-public-registry/charts/tunnel:<chart-version>@<chart-digest> \
  -n tools-east \
  -f values.yaml &&
  kubectl -n tools-east rollout status deployment/tools-east &&
  kubectl -n tools-east get pods -l app.kubernetes.io/component=gateway
```

Argo CD has its own instruction for this last step, a manual sync. Where it has none, it follows the Helm steps.